**Rehearsing what your users will do before hosting**

To find out whether teammates will be able to install your Claude Code plugins, you don't need to push anything to a git host first. The loop that users follow against a hosted catalog is the same one you can run against a folder on your machine. Make the folder, place a plugin in it, write and validate `.claude-plugin/marketplace.json`, register the folder with `claude plugin marketplace add`, install with `claude plugin install`, and check that the plugin loaded. That folder is a local plugin marketplace.